**Q: Any way to lint a Claude Code plugin before I launch a session with it?**

Yes, with the validate command. Point it at the plugin directory:

```bash
claude plugin validate ./my-first-plugin
```

It checks the plugin's manifest, the `plugin.json` file that names the plugin, and the skill frontmatter, the block between `---` lines at the top of `SKILL.md`. You can do this before running anything in the plugin.

On success, the command prints the manifest path it checked and `✔ Validation passed`. If you see `✘ Validation failed` instead, it lists the errors. Fix those and run the same command again.